**My MCP entry in Claude Desktop on 3P has `omitResource`, `tenantId` and `authorizationServer` all filled in, and it isn't loading. I figured more detail would help?**

Here it doesn't. `oauth.omitResource`, which drops the OAuth `resource` parameter for identity providers that reject it, needs exactly one way of naming the sign-in server: `tenantId`, a single `authorizationServer`, or `authorizationUrl` with `tokenUrl`. You set two, so remove one. The `managedMcpServers` entry also needs `clientId` and a `scope` that contains an API scope. If these conditions aren't met, the entry is not loaded.

```json
{
  "oauth": {
    "clientId": "<client-id>",
    "tenantId": "<tenant-id>",
    "scope": "api://<app-id>/<scope>",
    "omitResource": true
  }
}
```

Make sure the scope names this server's app, because a scope for another app is accepted.